Getting a deployed API URL into the frontend required an agent to push its infrastructure, wait, and then connect the pieces. The order adopted was this: commit and push CDK with stub handlers (Phase 2a); poll the SSM deploy-state record until succeeded and write full handlers afterward (Phase 2b); read the API URL from that record and create `frontend/.env` with `VITE_API_URL` (Phase 3). Phases 2a and 2b replaced a single earlier "Phase 2: Infrastructure + Backend". This sequence is the CDK-first deployment flow in Anthropic's archived riv2025-long-horizon-coding-agent-demo.